The Plugins API inventory for a Claude Enterprise organization is not limited to plugins uploaded through the API. Both members and administrators are able to add plugins in claude.ai. As a result, the list returned by `GET /v1/organizations/plugins` might contain plugins that none of the organization's own pipelines created.